Thinking display options are part of the thinking feature on Claude Platform. They come with their own beta headers, and they have their own behavior when a Claude API response is streamed. Related to this, certain Claude models write progress updates, which makes that behavior a per-model matter. Anthropic's thinking documentation lists the options, their headers, the streaming behavior and the models that write the updates.